**Asking an MCP server for the contents at a URI**

To obtain June 2027 calendar data, an AI application sends the server the URI `calendar://events/2027-06`. Under Model Context Protocol (MCP) version 2026-07-28, the same message also states the protocol version, who the client is (name and version) and what the client supports, all inside `_meta`:

```json
{
  "jsonrpc": "2.0",
  "id": 2,
  "method": "resources/read",
  "params": {
    "uri": "calendar://events/2027-06",
    "_meta": {
      "io.modelcontextprotocol/protocolVersion": "2026-07-28",
      "io.modelcontextprotocol/clientInfo": { "name": "example-client", "version": "1.0.0" },
      "io.modelcontextprotocol/clientCapabilities": { "elicitation": {} }
    }
  }
}
```

The JSON-RPC method for this operation is `resources/read`.